Empty input pieces, followed by a model call's input arriving all at once, are what a person's installed mod sees on `turn.step` in Claude Code under one particular guard. The pieces are delivered together only after the guarding mod has been told of the call. That guard is sec-default, the security mod for organizations, which keeps a record of the model's calls to stop user-installed mods from executing them ahead of the permission check.